**Enterprise member with custom roles can't upload a skill**

On the Claude Enterprise plan, the choice to upload a custom skill can be absent even when skills are turned on and the organization's **User-created skills** or **Members can create plugins** toggle is on. The cause may be the member's custom roles. Not every role has to allow uploads, since one is enough, but the choice stays missing when none of them does. An Owner can change this on request. What at least one role must include is **Create skills**.